**How a plugin's Python server locates the user's project**

A Python MCP server built for the Claude plugin directory doesn't start in the folder the user has open. It starts in the plugin's own folder, which keeps `uv` from taking an interpreter or a file out of the user's folder. The `uv run` option responsible is `--directory ${CLAUDE_PLUGIN_ROOT}`, where the variable names the directory the plugin is installed in. Because the starting folder belongs to the plugin, the server finds the project another way: Claude Code sets an environment variable for the server named `CLAUDE_PROJECT_DIR`, and the server reads it.